**Telling the model how a whole server works**

Tomás maintains a booking server with several tools. In testing, the booking tool gets called before any search has been run, and he has started copying a reminder about call order into every tool's description.

The Model Context Protocol (MCP), version 2026-07-28, has a place for guidance that covers the server as a whole. A server can include an `instructions` field in the result it returns for `server/discover`, and the order in which to call its tools is the kind of thing that belongs there. The AI application connected to the server can then add that text to the model's context.

This guidance is no guarantee. The model might never see the instructions, or might see them and not follow them. Tomás therefore still has to enforce permissions and limits in the server's own code, for example by rejecting a booking call that breaks his rules.